Seven tools are listed for one tours and activities plugin in the Claude marketplace. Three have names that refer to activities: search-activities, list-activities and get-activity-detail. Two refer to availability, namely check-availability and check-availability-batch. The remaining pair are add-to-cart and suggest-itinerary. Together they make up the tool set of the Civitatis plugin.